Agent feedback is the part of each task entry in the Claude Cookbook "Tool evaluation" report (September 2025) where the agent critiques the tools it used. In the sample report, produced by a recipe whose loop is configured with `claude-sonnet-4-6`, this feedback recommended giving the `calculator` tool a clear description. The description should state the supported syntax, the libraries or functions available, and the tool's limitations, and include examples of supported operations so that the model avoids trial and error.